One person has a draft crowded with text and wants it to be more visual. Another must extend a client deliverable with a new section. A third faces an empty file and an upcoming board presentation, and a fourth needs to look over someone's slides ahead of a meeting. All four jobs are typical work for Claude for PowerPoint, the add-in that brings Claude into the deck.